Preparing to let customers apply to Anthropic for zero data retention (ZDR), a Claude Platform vendor has an administrative check and an organizational one. First, it identifies an admin able to accept the Platform Zero Data Retention terms in the Verification Portal. Second, it confirms what the organization serving those end customers holds, asking the account team if it's missing: that organization needs a Legacy ZDR arrangement.